**Q: I want a cheat sheet for the usual Zoom Video SDK problems on Windows. What should go on it?**

The common-issues guide in the partner-built Zoom plugin (`anthropics/knowledge-work-plugins`) condenses its advice into four quick fixes:

1. If callbacks don't fire, add a Windows message loop.
2. For error 2 (`Internal_Error`, often meaning the video isn't ready yet), subscribe to video in `onUserVideoStatusChanged`.
3. For error 8 (`Call_Too_Frequently`), add `Sleep(200)` between calls.
4. For an abstract class error, implement all 80+ methods of the `IZoomVideoSDKDelegate` interface.

The message loop for the first fix looks like this:

```cpp
while (!done) {
    MSG msg;
    while (PeekMessage(&msg, NULL, 0, 0, PM_REMOVE)) {
        TranslateMessage(&msg);
        DispatchMessage(&msg);
    }
    Sleep(10);
}
```